**My doc search for Claude Mythos 5.2 points at Fable pages. Is that a mistake?**

*Honestly thought the index was broken. I want Mythos 5.2 and keep landing on Claude Fable 5.2 titles.*

Those are the right pages. Claude Mythos 5.2 is covered on two Claude Platform pages that carry the Claude Fable 5.2 name, and both apply to the two models. "What's New in Claude Fable 5.2" (`https://platform.claude.com/docs/en/models/fable-5-2/whats-new-fable-5-2.md`) gives capabilities, API changes and availability. "Prompting Claude Fable 5.2" (`https://platform.claude.com/docs/en/build-with-claude/prompt-engineering/prompting-claude-fable-5-2.md`) gives prompting advice. Open the first to learn what Claude Mythos 5.2 can do, what changed in the API and its availability, and the second when you're writing prompts for it.